An operations lead on a Team plan, Rafael, has been emailing copies of his onboarding instructions from Claude Cowork to coworkers. He wants two managers to make changes and everyone else only to look.

Project sharing covers this and is available on Team and Enterprise plans. Cowork projects share the same way as projects in Claude: Rafael gives people in his organization "Can view" or "Can edit" access. The two managers get "Can edit," the others get "Can view," and he can change or remove anyone's access later.

Two limits apply. Projects on the new version of projects (beta) can't be shared, so his must be a classic project. Group sharing is in beta for Enterprise plans, and Rafael is on Team.